**The `model` field of a Managed Agents agent**

`model`, in the example response of the Claude API's beta Get Agent endpoint (`GET /v1/agents/{agent_id}`), is an object rather than a plain string. It has four keys: `id`, `effort`, `inference_geo` and `speed`. The model's identifier is in `id`, and `effort` is itself a nested object with a `type` key.

```json
"model": {
  "id": "claude-opus-5-5",
  "effort": {
    "type": "low"
  },
  "inference_geo": "inference_geo",
  "speed": "standard"
}
```